# Flash cards: pointer behavior in Claude computer use

These cards cover the mouse and zoom members of `computer_toolset_20260801`, the Claude API toolset that lets a model such as Claude Opus 5.5 control a desktop through your application.

**Front:** A `double_click` block arrives with no `coordinate`. What do you do?
**Back:** Double-click at the current cursor position. `left_click`, `right_click`, `middle_click`, `double_click` and `triple_click` share one input shape, an optional `coordinate: [x, y]` plus optional modifier keys in `text`. A `scroll` without `coordinate` also acts at the cursor.

**Front:** What does `"scroll_amount": 3` measure?
**Back:** Three clicks of the scroll wheel, in the `scroll_direction` given: `"up"`, `"down"`, `"left"` or `"right"`.

**Front:** Claude keeps fumbling a scrollbar. What is the suggested remedy?
**Back:** Prompt it to use keyboard shortcuts. The same advice applies to dropdowns.

**Front:** Which member moves a slider from `[200, 300]` to `[600, 300]` in one call?
**Back:** `left_click_drag` with `{"start_coordinate": [200, 300], "coordinate": [600, 300]}`, which presses, drags and releases.

**Front:** How is a drag performed when `left_click_drag` can't express it?
**Back:** With `mouse_move`, `left_mouse_down` and `left_mouse_up`. Used alone, `mouse_move` moves without clicking, which produces a hover.

**Front:** What makes Claude call `zoom`?
**Back:** A question about something illegible at the screenshot's default resolution, for instance line numbers, status-bar text, tab titles, button labels or sidebar file names. Naming a specific region or element helps when Claude doesn't zoom.

**Front:** Claude zooms and then clicks `[120, 210]`. Which image do the numbers refer to?
**Back:** The full screenshot, never the zoomed view.